A quality lead reviewing an agent for refund requests notices that a single accuracy score treats a typo and a payment to the wrong customer as equal mistakes. He wants the approval standard to tell them apart.

Anthropic's forward deployed engineering (FDE) playbook, "How Anthropic's engineers turn ideas into AI agents" (December 7, 2026), handles this within the acceptance criteria, which are everything approvers will judge the agent on. One criterion is critical errors: a short list of mistakes, agreed upon with risk and compliance, that the agent must never make or that must always be caught.

The FDE team adds that tiering types of risk allows a team to set accuracy targets per risk tier, so the quality lead could give different kinds of mistakes different targets.